**Q: Wait, my deployment shows a budget amount of "2500" USD. Did someone give this agent a $2,500 limit?**

No, that value is $25. In the Claude API's Managed Agents beta, a budget's `amount` is expressed in cents, and it is sent as a string instead of a number. The sample response from Get Deployment (`GET /v1/deployments/{deployment_id}`) shows the same figure:

```json
"budget": {
  "type": "limit",
  "max_list_cost": {
    "amount": "2500",
    "currency": "USD"
  }
}
```

The `budget` object has `"type": "limit"` and a nested `max_list_cost` object with two fields, `amount` and `currency`. To display dollars, parse the string and divide by 100: "2500" becomes $25, and "500" becomes $5.